`redacted_at` and `redacted_by` record redaction on a memory version in a Claude Managed Agents memory store on Amazon Bedrock (beta). `redacted_at` is a date-time giving when the version was redacted, and `redacted_by` is the caller that did it. Both are `null` on a version that has not been redacted. `redacted_by` can be a person, an IAM role, an IAM user or a root user, and it is never a session, because no memory tool redacts.

```json
{
  "redacted_at": null,
  "redacted_by": null
}
```